**`customToolUseId`: is that my tool's name, or something I generate?**

Neither. In Claude Managed Agents, `customToolUseId` is the `id` of the `agent.custom_tool_use` event that you are responding to, a value such as `sevt_abc123`. Take it from the event in which the agent requested your custom tool, and put it on the result so the result refers to that request. In the Anthropic Java SDK (beta namespace), the setter is on the builder for `BetaManagedAgentsUserCustomToolResultEventParams`:

```java
BetaManagedAgentsUserCustomToolResultEventParams.builder()
    .customToolUseId("sevt_abc123") // id of the agent.custom_tool_use event
    .addTextContent("All 42 tests passed.")
    .build()
```

Add that object to an `EventSendParams` with `addEvent`, then deliver it through `client.beta().sessions().events().send(session.id(), ...)`.